**Turning off idle compaction in Claude Code**

Someone who sees a notice after Claude Code performs an idle compaction and would rather not have it happen can switch it off. Since Claude Code 2.1.302 (October 16, 2026), those notices explain how to disable it. The control for disabling and re-enabling arrived in the same version: open `/config` and use the row labeled `Idle compaction`.